Students in a chemistry lab simulator watch an agent run virtual titrations through tools. Their instructor wants a side feed that covers the steps the agent takes and also why it chose them. On Claude Opus 5.6 (`claude-opus-5-6`), that feed is mostly blank, because `thinking` blocks are empty by default.

Setting the `display` field of `thinking` to `"summarized"` fills it. Claude Opus 5.6 then returns summaries of its reasoning and of its progress updates, which are the passages between tool calls longer than a sentence or two. In Python:

```python
thinking = {
    "type": "adaptive",
    "display": "summarized",
}
```

The field is `display_` in Ruby and `Display` in C# and Go. The two kinds of summary arrive mixed together, which suits a single feed. They aren't the model's original wording, so the simulator should use them only for display.